The `status` field of a Security posture activity in the Compliance API Activity Feed carries the value of the attestation, a person's recorded statement about a security control (one recommended setting or practice). One value is `accepted_risk`, labeled Accepted risk. It means the control is not in place and the organization accepts the risk of that.

```json
{
  "control": "directory_sync_enabled",
  "status": "accepted_risk"
}
```